**Reply to a colleague who asked whether `ant` is worth trying**

Marek,

You said your `curl` snippets for the Claude API work and you wonder what a dedicated tool would add. `ant` is the API's command-line tool. Every API resource shows up as a subcommand, and it can format output, filter responses and read YAML or JSON files as input.

Against `curl`, you gain four things. You stop writing JSON bodies by hand, since typed flags or YAML on stdin build them. An `@path` reference inlines a file's contents into a string field. `--transform` extracts fields from a response. List endpoints are paginated for you.

What you get back will look familiar. `ant messages create`, which calls the Messages API, returns the full API object: `model`, `id`, `"type": "message"`, `"role": "assistant"`, a `stop_reason` such as `end_turn`, and `usage` with `input_tokens` and `output_tokens`. The reply itself is in the `content` array, in a block marked `"type": "text"`.

Since your PC runs Windows, you can install it in Windows Subsystem for Linux (WSL):

```bash
curl -fsSL https://platform.claude.com/install/ant.sh | sh
```

One warning applies there. If you sign in with the CLI inside WSL, your application code should also run inside WSL so that it finds the sign-in.

I remember that you use fish. `ant @completion` generates completion scripts for `bash`, `zsh`, `fish` and `pwsh` (PowerShell), and yours installs like this:

```bash
ant @completion fish > ~/.config/fish/completions/ant.fish
```

Ilse